Security bugs, performance regressions and committed credentials are the problems that the legal document delivery company ABC Legal wants caught before code is merged. An agent runs multi-model analysis on every pull request in four of the company's codebases to find them, and engineers hold off merging until its review is in. Anthropic's August 17, 2026 customer story on ABC Legal's use of Claude Managed Agents names this agent the AI Code Reviewer.